**Q: New here. I want to send Claude Opus 5.5 some whiteboard photos plus a huge spec, and get back a write-up with a generated picture. Possible?**

The input half works, and the picture doesn't. Claude Opus 5.5 (`claude-opus-5-5`) accepts text and images as input, but its output is text only, so you can get the write-up and not a generated image.

Two size limits apply. The context window is 1M tokens, which comes to roughly 555k words on the current tokenizer. The maximum output is 128K tokens on the synchronous Messages API.

The 128K figure is specific to synchronous calls. On the Message Batches API, a beta option raises the Claude Opus 5.5 output limit to 300k tokens when you send the `output-300k-2026-03-24` beta header.